Reviewing usage for his engineering group, Samuel sees requests for Haiku 4.5 passing through the company's Claude apps gateway, although no developer chose that model for a session. He wonders whether something is misconfigured.

The traffic is expected. Besides the turns a developer sees, Claude Code makes background requests. Claude Code 2.1.295 (October 8, 2026) improved background requests behind a Claude apps gateway to use Haiku 4.5 instead of the session's model.

There is a fallback: where the gateway does not serve Haiku 4.5, background requests use the session's model. The outcome therefore depends on what Samuel's gateway offers. If it serves Haiku 4.5, background requests go to Haiku 4.5. If it does not, they run on whichever model the developer's session uses.